**Q: Which costing methods does TRES Finance support?**

A: There are six, according to the tres-cost-basis skill in the TRES Finance plugin for Claude Code: `FIFO`, `LIFO`, `AVG`, `MAX_GAINS`, `MAX_LOSSES` and `FIFO_IMPAIRMENT`. TRES Finance calls these cost basis strategies, and the same six names are the values of the `CostBasisStrategy` enum used when updating the strategy. FIFO and LIFO dispose of lots by acquisition order, AVG uses a weighted average cost, MAX_GAINS and MAX_LOSSES order lots by cost, and FIFO_IMPAIRMENT adds impairment accounting support to FIFO. When an organization has no strategy configured, the skill tells Claude to present all six and ask the user to pick one.